A marketing chief at a hotel group spends her agency meetings asking when the numbers will be ready, and she would prefer to spend them deciding things. Amedeo Guffanti, Global Managing Director of JAKALA's Activation Business Line, described that exact change in Anthropic's case study of the Milan-based data and AI company. Activation is the JAKALA business that runs media, campaign and engagement delivery for global clients.

"The conversation with a CMO is no longer 'when will we have the analysis?'" Guffanti said. "It is 'the analysis is here, what do we want to do?'" A CMO is a chief marketing officer. His remark concerns accounts where Claude-based agents reason over campaign data and propose actions for human teams to approve. On those accounts, an optimization cycle that took 5 to 7 working days now completes in under 24 hours.